**First request to the Claude Code Analytics API**

*New to this. Our admin handed me a Console Admin API key so that I can fetch Claude Code metrics. What URL do I hit, and where does the key go?*

The Claude Code Analytics API lives at the path `/v1/organizations/usage_report/claude_code`, and the Console Admin API key goes in the `x-api-key` header. Here is a cURL request, assuming the key is stored in the environment variable `ANTHROPIC_ADMIN_KEY`:

```bash
curl "https://api.anthropic.com/v1/organizations/usage_report/claude_code?starting_at=2025-09-08" \
  -H "anthropic-version: 2026-10-21" \
  -H "x-api-key: $ANTHROPIC_ADMIN_KEY"
```

The example also sends the `anthropic-version` header with the value `2026-10-21` and passes a date, `2025-09-08`, in the `starting_at` query parameter. This API reports daily Claude Code productivity metrics for each user in a Claude Platform organization.